**Q: What goes wrong with old thinking configs on current Claude models? I'd assumed they're either ignored or handled gracefully.**

Neither was observed. There are two failure modes.

A dated budget-tokens shape was rejected outright, at the field level, on every current Claude model, as verified by probe. No comparison could run until it was re-authored.

The period-correct form that does run everywhere fails quietly: requests succeed and cost inflates. This is the worse case, because no error forces you to notice it. In a cost-reduction search, review the thinking configuration against the current Claude API surface before measuring anything, even if every request returns successfully.